**I set `"transport": "http"` for a remote server in my org-plugins plugin's .mcp.json and pointed it at our short URL that forwards to the real host. Is that right?**

Two things need to change. In the `.mcp.json` of a plugin in Claude Desktop on 3P's system-wide `org-plugins/` directory, a remote MCP server uses `type`, not `transport`, set to `http` or `sse`. The `url` must also be the server's final address, because Claude Desktop doesn't follow redirects to another address.

```json
{
  "mcpServers": {
    "internal-search": { "type": "http", "url": "https://mcp.example.corp", "oauth": true }
  }
}
```

Beyond `type`, a remote entry supports only `url`, `headers`, and `oauth`.